**Problem-solving through thought sequences in MCP**

Dynamic and reflective problem-solving by means of thought sequences is the purpose of one official Model Context Protocol (MCP) reference server. MCP servers give Large Language Models (LLMs) secure access to tools and data sources, and the server for this purpose is Sequential Thinking. It is among the seven current reference servers, located at `src/sequentialthinking` in `modelcontextprotocol/servers` on GitHub.